**The Anthropic TypeScript SDK won't run in my browser. Is there a switch, and is flipping it enough?**

There is a switch, though it isn't always sufficient. `@anthropic-ai/sdk` has browser support off by default so that API credentials aren't exposed. You turn it on by setting the client option `dangerouslyAllowBrowser` to `true` when you construct the `Anthropic` client.

Even with that option set, certain organization and workspace settings continue to block browser requests to the Claude API, which then fail with a 401 error. Zero data retention (ZDR) is one such setting. If you see a 401 after enabling the option, check those settings. Apart from development or debugging on your own computer, send requests from your back end, because a key in page code can be copied.